**Code artifacts still exist after I deleted the chat**

*I assumed that deleting a claude.ai chat wipes everything made inside it, code artifacts included. Our Claude Enterprise cleanup script only calls Delete chat in the Compliance API. Is that enough?*

No, that assumption is wrong for code artifacts. Deleting a chat leaves two groups of them in place: the code artifacts that Claude created in the chat, and the ones a user created by sharing content from the chat. The Compliance API has a separate endpoint for these, called Delete code artifact. Add a step to your script that calls it for each code artifact you want removed, because the chat delete will not do that work.